**Turning on shell command requests with the Anthropic Python SDK**

To let Claude ask an application to run shell commands, add one entry to the `tools` argument of a `client.messages.create` call. This Python example does so for `claude-opus-5-6`:

```python
import anthropic

client = anthropic.Anthropic()

response = client.messages.create(
    model="claude-opus-5-6",
    max_tokens=1024,
    tools=[{"type": "bash_20250124", "name": "bash"}],
    messages=[{"role": "user", "content": "Run the test suite in this project."}],
)
```

That entry enables the Claude API's bash tool. The `type` value shown, `bash_20250124`, identifies the tool's current version and is the one new integrations should use.